Move to a new computer is an optional feature of Claude Desktop connected to Claude for Government, and an administrator can turn it on. It works in two stages: you export your Claude Desktop data to a zip file on the old computer, then you import that zip file on the new one. The move is possible only if your organization allows it. Both computers need an up-to-date Claude Desktop, and both must run the same operating system.